A background job gains little from a faster first token, because nobody is watching it. A chat or voice product on the Claude API is different, provided two more things are true: its shared prefix is big enough for a cold cache write to feel slow, and it has a moment before traffic, such as worker boot, post-deploy, app startup or a scheduled window's start. Only with all three is it worth paying a cache-write charge early, which is what pre-warming the prompt cache with `max_tokens: 0` does.